**Default signing algorithm for mcp-publisher domain login**

*If I leave off `--algorithm`, what does `mcp-publisher` use?*

It uses `ed25519`. That default applies to both forms of domain-based login to the official MCP Registry (in preview): `mcp-publisher login dns` and `mcp-publisher login http`.

Omitting the flag is fine when your published proof record, meaning the DNS TXT record or the `mcp-registry-auth` file that holds your public key, declares the same algorithm in its `k=` field:

```text
v=MCPv1; k=ed25519; p=CmELkdW27Q+pySZRD1ezkXAG/SbeDhGWAjtuKKMKixg=
```

A record that declares `k=ecdsap384` does not match the default, and verification fails unless you set `--algorithm` to agree with it.